# Code Review: Three MCP Tools for One Long-Running Operation

**Change under review.** A Model Context Protocol (MCP) server replaces its `long_running_tool` with three tools:

```
start_long_running_tool                // starts the work, returns a tracking token such as a job ID
get_long_running_tool_status(token)    // returns the current status
get_long_running_tool_result(token)    // returns the result, if available
```

**Comment 1: this is a known workaround.** SEP-1686, the MCP tasks proposal created on 2025-10-20, describes exactly this split as a way for servers to offer status checks and late retrieval without tasks. It appears to solve the use case, with compromises.

**Comment 2: the agent becomes the poller.** Tools are generally expected to be orchestrated by an agent, so these three tools leave polling to the agent. SEP-1686 calls agent-driven polling unnecessarily expensive and inconsistent. Prompt engineering is needed to make the agent poll at all, and the application cannot know whether the agent will use the tools according to this server's contract.

**Comment 3: the host cannot take over.** Tool-splitting rests on convention. This server uses three tools for one conceptual operation, and another server might use more for a complex, multi-step operation. That variation makes it impossible for a host application to own the orchestration.

**Requested change.** Consider MCP tasks, which let a client query state and results through a task ID. Note where they are defined: the draft specification moves tasks from the core protocol into the `io.modelcontextprotocol/tasks` extension (SEP-2663). Avoid copying the snippets in SEP-1686 as a finished implementation, since they are non-normative pseudocode that targets the v1 SDKs.